Which rules on a PHP model class does the Claude API enforce itself? In the Claude PHP SDK's structured outputs support (responses shaped by a JSON schema), five `#[Constrained]` arguments stay in the schema that is sent. They cover a field's descriptive text, its string format, a constant value, the class of an array's elements and an array's minimum size. The argument names are `description`, `format`, `const`, `itemClass` and `minItems`, together called API-enforced constraints.

```php
#[Constrained(itemClass: Address::class, minItems: 0)]
public array $addresses;
```

A minimum such as three elements cannot be expressed with `minItems`, since its only permitted values are 0 and 1.